`spend_summary` is a field on a spend limit increase request, a member's request for a higher limit, in the Spend Limits API for Claude Enterprise organizations. While the request is `pending`, the field normally holds live data: the requester's current effective spend limit and their period-to-date spend, meaning spend accrued since the current period began. That is enough to approve or deny without a separate lookup. The field might be `null` if the summary could not be computed.